At a university's research office, Tomasz manages training and holds a custom role in the Claude Enterprise organization. He is neither an Owner nor an admin. He would like to ask Claude in a chat how the organization uses Claude, and he wonders whether his role allows it and why he hasn't seen it working.

Smart Reports MCP is the feature for such questions. Owners, admins, and custom roles with Analytics access can use it, so Tomasz qualifies if his custom role includes Analytics access.

Its default state may explain why nothing has appeared. Smart Reports MCP is off by default, and as of Dec 17, 2026 it is in beta for eligible Claude Enterprise organizations. An Owner has to turn it on under Organization settings > Organization > Capabilities > Analytics, and Tomasz then turns it on under his own Settings > Capabilities.